**`{"role": "assistant", "content": "The answer is ("}` in a Python request**

This message is a prefill: developer-written text that closes `messages`. It stops just before the option letter, so Claude Opus 4.5, which is deprecated on Anthropic-operated platforms, writes the letter first.

```python
import anthropic

message = anthropic.Anthropic().messages.create(
    model="claude-opus-4-5-20251101",
    max_tokens=1,
    messages=[
        {"role": "user", "content": "What is Latin for ant? (A) Apoidea, (B) Rhopalocera, (C) Formicidae"},
        {"role": "assistant", "content": "The answer is ("},
    ],
)
```

`max_tokens=1` fits a one-letter reply only, and the Messages API reports `stop_reason` as `max_tokens`. Raise the limit for anything longer.